At the morning meeting, a production supervisor sees an output figure on the Operations dashboard that looks old. Did the dashboard fail to update, or did the export feeding it fall behind?

The Claude for Manufacturing artifact style guide handles this in the header. A live dashboard (Operations or the Quality Register) carries two clocks in place of the single "Generated" line that other pages use. "Updated" says when this version was published, and "data as of" says how fresh the data under it is.

```html
<p class="meta">Fairview Plant · Updated Sep 1, 2026 04:12 · data as of Sep 1, 2026 03:52</p>
```

The two times differ, and the guide says a reader needs both to know whether a stale number is the run's fault or the export's.